**`CLAUDE_CODE_PLUGIN_KEEP_MARKETPLACE_ON_FAILURE`**

`CLAUDE_CODE_PLUGIN_KEEP_MARKETPLACE_ON_FAILURE` is a Claude Code environment variable that changes how background auto-update reacts to a failed check. A user sets it to `1`:

```bash
CLAUDE_CODE_PLUGIN_KEEP_MARKETPLACE_ON_FAILURE=1
```

With it set, when the background check for new commits can't reach or authenticate to a plugin marketplace's remote, Claude Code keeps the existing checkout and doesn't attempt to clone the marketplace again. Plugins keep working from the last synced state.